**Q: Do I have to index my repo or upload it somewhere before Claude Code can find its way around?**

No index is required. Anthropic's May 2026 article on large codebases explains that Claude Code operates locally on the developer's machine and doesn't need a codebase index to be built, maintained or uploaded to a server. It navigates the way a software engineer would. Claude Code traverses the file system, reads files, uses grep (a text search tool) to find exactly what it needs, and follows references across the codebase. Anthropic calls this approach agentic search, and it differs from tools that embed the whole codebase ahead of time and retrieve chunks from an index.